**A lengthy document that arrives late or cut short**

A request to Claude Fable 5.1 for a long design document takes much longer than expected, or it stops upon reaching `max_tokens`. A likely explanation is extended thinking time ahead of the writing, and the remedy is to leave room for a long output. Look at the effort level in the request, since this behavior is associated with the top two settings, `xhigh` and `max`.